**Q: We're auditing an old install of the Anthropic TypeScript SDK. Our wish list is a Vertex EU region, token budgets, headers from the environment, custom file size caps and the workspace ID from responses. How far do we upgrade?**

Go to 0.118.0 or later, which includes all five. The Anthropic TypeScript SDK added them in these releases:

- Vertex EU region: 0.88.0 (2026-04-10)
- Token budgets, along with `user_profiles`: 0.90.0 (2026-04-16)
- Setting headers via env: 0.92.0 (2026-04-30)
- Custom file size caps: 0.99.0 (2026-05-27)
- Helpers for accessing the workspace ID in response headers: 0.118.0 (2026-08-18)

If you can do without the workspace ID helpers, 0.99.0 covers the other four.